# True or false: five claims about Claude Fable 5.1 and Claude Mythos 5.1

Both models launched on September 1, 2026, Claude Mythos 5.1 for Project Glasswing participants. Each claim below is judged against the terms of that launch.

**"Setting `tool_choice` to type `tool` is the way to get valid tool inputs."**
False on these two models. The types `any` and `tool` were not supported and return a 400 error, while `auto` and `none` were unchanged. Strict tool use or structured outputs guarantee tool inputs that conform to a schema.

**"A conversation can move to an older model and keep its reasoning."**
False. A thinking block, which holds the model's reasoning, was preserved only for the model that produced it or a newer one. If a router sends a Claude Fable 5.1 conversation to an earlier model, the API drops the replayed blocks.

**"Reading from the prompt cache costs $0.25 USD per million tokens."**
True for these two models at launch, where that figure was 0.025x the base input price. Cache write prices stayed as they were. The number does not carry over to other models, because cache read pricing differs by model.

**"Watermarking has to be switched on in the request."**
False. Text that either model generates carries Anthropic's text watermark. Supported image, video, and audio files that Claude produces through the code execution tool carry C2PA Content Credentials when retrieved through the Files API on the Claude API. Neither kind of marking calls for changes to requests or to response handling.

**"Any organization under zero data retention can call them."**
False. Like Claude Fable 5, both require 30-day data retention. They aren't available under zero data retention unless Anthropic expressly authorizes it.